The Claude Code commands `/login` and `/logout` don't sign you into a claude.ai subscription when the provider is Claude Platform on AWS, the Anthropic-operated Claude API with AWS authentication, IAM access control, and AWS Marketplace billing. Authentication for this provider runs through one of two things: your AWS credentials, used for SigV4 request signing, or a workspace API key generated in the AWS Console.